**Group settings override in both directions**

A group's installation setting on an organization-owned Claude Enterprise plugin substitutes for the organization-wide value; the two are not combined. With `required` set for the organization and `available` held by the Pilot group, Pilot members get `available`. When a pilot ends and the plugin goes to the whole organization, set the organization-wide value first and then remove the group's setting. The Plugins API endpoints for those steps are:

```
POST /v1/organizations/plugins/{plugin_id}/installation_settings/{target}
DELETE /v1/organizations/plugins/{plugin_id}/installation_settings/{target}
```